**`focus: true` and buttons in the Claude Code VS Code extension**

`focus: true`, passed to `$.ui.open` by a Claude Code mod, requests keyboard focus for a pane. The VS Code extension's chat panel grants the request only when three things hold: the panel has focus, Claude is idle with no question waiting, and the prompt box is empty. Buttons also differ in the panel, because they have no hotkeys. The user clicks a button, or presses Enter on it once it has focus.

```javascript
await $.ui.open({ id: 'hello-tabs', title: 'Hello tabs', focus: true })
```